**Leaving `oauth.scopes` unset in Claude Code**

`oauth.scopes` is the config setting that pins the OAuth scopes Claude Code requests for a Model Context Protocol (MCP) server. Leaving it unset lets the MCP server determine the requested scope set. Claude Code then does not ask for the full `scopes_supported` catalog listed in authorization server metadata that it discovered automatically. One exception applies: when `authServerMetadataUrl` points Claude Code at a specific metadata URL, the metadata fetched from there still supplies its `scopes_supported` as the requested scopes.